Pub quiz hosts use a question generator built on the Claude API, and the developer wants a plan for a request that gets declined. He would like a second model to try, and he is unsure whether that logic has to live in his own code.

A declined request comes back as a successful Messages API response with `stop_reason` set to `refusal`. The handling is to read `stop_details` and retry on a fallback model, meaning another model that receives the refused request.

Claude Platform supports two ways of doing the retry. It can happen server-side, or the application can perform it in its own client code after seeing `refusal`. The developer can choose either. If his requests enable Resumable Messages (beta), he follows that feature's steps for `refusal` instead.